Security researchers who find and report potential vulnerabilities in good faith have Anthropic's stated appreciation in the policy that accompanies the `ant` CLI, the terminal tool for the Claude Platform. That same policy states: "The security of our systems and user data is Anthropic’s top priority." It also says who maintains the software, namely Anthropic. The document is SECURITY.md, the security policy in the anthropics/anthropic-cli repository on GitHub.